**Agent A worked through a hard bug. Can I paste its thinking blocks into a fresh conversation so agent B inherits the reasoning?**

That transfer doesn't work. On Claude models with preserved thinking, such as Claude Fable 5.1 and Claude Sonnet 5.6, thinking stays valid only while what came before it is unchanged: the system prompt, the tools and the earlier messages. Agent B's conversation has a different history, so agent A's blocks can't move into it.

Begin agent B's conversation from a summary instead: what the bug was, what was tried and what was concluded. A fork is a different case, because it resends the original `system`, `tools` and earlier `messages` with their previous values and only appends new messages.